A coffee importer's compliance manager has a list of supplier farms and needs to know whether any plot lost forest after the date that European rules set, which supplier records are incomplete, and how to produce the signed declaration the regulation calls for.

EUDR compliance, a plugin listed in the Claude marketplace at claude.com/marketplace/plugins/eudr-compliance, covers those three jobs. EUDR stands for the EU Deforestation Regulation. According to its listing, the plugin checks farm plots for forest loss after the regulation's cut-off, finds missing Article 9 information for each supplier, and prepares a signed Annex II Due Diligence Statement. The manager would use it to screen the plots, see which suppliers still lack Article 9 information, and then prepare the statement. The listing warns that some of the plugin's tools do more than read, so preparing the statement is not a read-only step.